An orchestra's box office chatbot is getting a new Amazon S3 bucket, and the engineer wants to save effort by borrowing an encryption key from a different AWS account in another region.

That key doesn't fit. The bucket is customer-owned storage for Enterprise Frontier Safeguards (EFS, in beta), holding a workspace's Sealed Safety Data. When built with your own tooling, its KMS key is created in the bucket's AWS account and in the bucket's region. It matches the key in the CloudFormation template from the Claude Console: single-region, symmetric, rotation on.

The key policy is copied from the template too. It lets your account administer the key, and it lets Amazon S3 call `kms:GenerateDataKey` for this account and this bucket so that S3 Inventory can deliver its daily reports. **Test setup** checks neither the policy nor rotation, so the engineer compares both with the template himself.